**Design note: why test traces stay on disk**

Eval hill-climbing for a Claude-powered app (`/claude-api hillclimb`) splits cases into a train set, whose transcripts are read to propose changes, and a held-out test set, which measures the result. The train/test wall is the rule that test material never informs a proposed change. One tempting way to build the wall is to avoid saving test transcripts at all. The loop takes a different approach.

The wall sits at the hand-off. The Analyze step, which proposes the next change, is passed only the train files. Test traces are still written, because the report needs them and so do the before/after pairs shown at the end of the work.

The runner therefore treats both splits alike when it saves output. Each round, in its directory `vN/`, it writes per-case rows to `vN/results.jsonl`, the aggregate to `vN/summary.json`, and one transcript per case and repetition to `vN/traces/<id>_rep<k>.json`. The score history in `trajectory/scores.tsv` is derived data: the full or lite report builder regenerates it from those files, and the runner never writes it.

Two further rules keep that history meaningful. Every round runs the complete eval, all cases at the chosen rep count, so that any two scores can be compared directly. And a round counts only if its infrastructure behaved like the baseline's. Retries, timeouts and served-model mismatches are recorded in `errors.jsonl`, and a round with a grossly different error profile is discarded and run again.